An IT support technician, Fatima, has three tickets from staff whose Claude Code `/status` shows a `Profile` row when they want their claude.ai account. None of them has a profile or federation environment variable set.

That leaves the active Anthropic profile, the credential file selected by `active_config` or named `default`. The fix depends on how the person last signed in to it:

- From Claude Code, with a Console account and no API key: run `/logout`.
- With `ant auth login`: run `ant auth logout` in the shell.
- Any other active profile: move the profile's file out of `configs/` in the Anthropic configuration directory, by default `~/.config/anthropic` on macOS and Linux or `%APPDATA%\Anthropic` on Windows.

Fatima asks each person how they signed in, applies the matching step, then has them restart Claude Code and run `/login` to select the claude.ai account.